Months ago, Anthropic admitted a fitness coaching company to a limited preview of a capability. Today a developer there is planning a new service in a Google Cloud project and lists that capability as "already approved."

The approval may not cover the new service. Some beta features are open only to selected organizations. Account setup for Claude Models on Google Cloud (Anthropic managed) creates a new Anthropic organization for the Google Cloud project, separate from any Anthropic organization the company already has, including a Claude Enterprise organization. To use one of these restricted beta features, that newly created organization needs its own access.

The developer should therefore confirm access for the organization that setup created before building on the feature. If the feature isn't listed as either supported or unsupported on this offering, the Anthropic account representative is the person to ask about availability.